Enforcing read-only access to Salesforce takes a deliberate step when a plugin's server is able to change data, even if its skill only reads. One Claude marketplace listing gives this instruction about its included Salesforce server: "Block its write tools to enforce read-only." That server can create, update and delete any records the user's account can edit, while the skill does nothing beyond reading. The plugin carrying this warning is Sales Analytics Agent.